**Collect first, execute after the stream's turn ends**

An application streaming a reply from Claude with browser use enabled should hold off on touching the browser until the turn is over, then run the calls as a batch in order. During the stream there is nothing to stitch together for a member's arguments: something like `{ "url": "https://example.com/docs" }` shows up intact. With `browser_toolset_20260801`, each member's `input` is delivered as a single complete `input_json_delta`.